Anthropic's clinical-trial-protocol skill, a Claude Code skill in the healthcare plugin of the anthropics/healthcare repository, gives Claude two points to remember about medical devices during research. Its notes say: "Predicate devices are critical; classification determines pathway and requirements". Classification means placing the device in Class I, II or III, and predicates are the devices that the skill searches for in the FDA's 510(k) Database.